The `ant` CLI is the command-line tool a person uses to sign in and get an `org:admin` token for managing a Claude Console organization, a task that requires its latest version. On macOS, Linux or Windows Subsystem for Linux (WSL), this curl command installs it:

```bash
curl -fsSL https://platform.claude.com/install/ant.sh | sh
```

Homebrew is a second option on macOS:

```bash
brew install anthropics/tap/ant
```